"Organize by purpose" is Anthropic's best practice for structuring custom skills in Claude. Custom skills are skills that users create and upload to teach Claude their specific workflows. The guidance is to create separate skills for different purposes rather than a single skill that is meant to do everything. For example, brand guidelines and spreadsheet debugging are different purposes, so they would each get their own skill.